# How to Review Spend Limit Increase Requests with the Claude API

An organization can work through its spend limit increase requests in the Claude API in three steps: list them, inspect one, and then approve or deny it.

**Step 1: List the requests.** The list call returns spend limit increase requests with the most recent first.

```
GET /v1/organizations/spend_limit_increase_requests
```

**Step 2: Retrieve the one you want to review.** Put the request's ID in place of `{spend_limit_increase_request_id}` to fetch that request alone.

```
GET /v1/organizations/spend_limit_increase_requests/{spend_limit_increase_request_id}
```

**Step 3: Approve or deny a pending request.** A request's status has the type `SpendLimitIncreaseRequestStatus`, which allows exactly three values: `"approved"`, `"denied"` and `"pending"`. The approve and deny endpoints are both described as acting on a pending request, so `"pending"` is the status that this step concerns.

To grant the request, send a `POST` to its `approve` path:

```
POST /v1/organizations/spend_limit_increase_requests/{spend_limit_increase_request_id}/approve
```

To turn the request down, send a `POST` to its `deny` path:

```
POST /v1/organizations/spend_limit_increase_requests/{spend_limit_increase_request_id}/deny
```

The HTTP method separates the two kinds of call. Listing and retrieving use `GET`, while approving and denying use `POST`. The approve and deny paths are the retrieval path from step 2 with `/approve` or `/deny` appended, and they take the same ID.